**Q: Building on the Agent SDK. I want only my own subagent types available, none of the built-ins. How?**

Set the `CLAUDE_AGENT_SDK_DISABLE_BUILTIN_AGENTS` environment variable to `1`:

```bash
export CLAUDE_AGENT_SDK_DISABLE_BUILTIN_AGENTS=1
```

This removes all built-in subagent types, such as Explore, Plan and general-purpose, so that you supply only your own. It applies in the Agent SDK and in Claude Code's non-interactive mode.

Since `general-purpose` is one of the built-in types, note the related error: when a session has no `general-purpose` subagent to fall back on, an Agent tool call that omits `subagent_type` fails with `subagent_type is required`.